**Glossary: five types in the Claude API C# SDK that hold a choice**

A *union* type in Anthropic's C# SDK holds exactly one of several alternative types, and an enum holds one of several named values. These entries list what each choice allows.

**`CacheControlEphemeral`.** The marker that requests prompt caching. An empty constructor call is complete: `Type` becomes `"ephemeral"` without being assigned, and `Ttl`, the cache lifetime, is optional. A caller who wants a specific lifetime picks `Ttl.Ttl5m` or `Ttl.Ttl1h`:

```csharp
CacheControl = new() { Ttl = Ttl.Ttl1h },
```

**`DocumentBlockParamSource`.** The union behind `DocumentBlockParam.Source`. It has five members: `Base64PdfSource`, `UrlPdfSource`, `PlainTextSource`, `ContentBlockSource` and `FileDocumentSource`.

**`Effort`.** The enum of effort levels, with four values: `Effort.Low`, `Effort.Medium`, `Effort.High` and `Effort.Max`. It is assigned inside the request's `OutputConfig`:

```csharp
OutputConfig = new OutputConfig { Effort = Effort.Medium },
```

**`MessageCountTokensTool`.** The union for tool definitions in `MessageCountTokensParams.Tools`, used when counting tokens through `client.Messages.CountTokens`. It is a separate type from `ToolUnion`, which `MessageCreateParams.Tools` takes for message creation. Where the distinction affects the code, the C# compiler reports it.

**`MessageCreateParamsSystem?`.** The nullable type of the `System` property on `MessageCreateParams`. It accepts a system prompt as a plain `string` or as a `List<TextBlockParam>`:

```csharp
System = "You answer in one paragraph.",
// or
System = new List<TextBlockParam> { new() { Text = "You answer in one paragraph." } },
```